You've changed an Amazon Bedrock account's retention mode to `none` to offer end customers zero data retention (ZDR), and one model still has no verdict because the earlier `allowed_modes` lookup on `bedrock-mantle` didn't find it. Call the model and watch what comes back. An answer shows that the account can use it with ZDR. A rejection tied to the retention mode calls for two actions: restore the mode you noted before the change, and get in touch with your Anthropic account team. That rejection arrives as a `ValidationException`.